Telling Claude Fable 5.1 that nobody is watching in real time does much of the work of stopping needless permission requests on autonomous tasks. The wording to preserve unchanged is: "You are operating autonomously. The user is not watching in real time and cannot answer questions mid-task, so asking 'Want me to…?' or 'Shall I…?' will block the work." These words begin the autonomy block, the system prompt text that Anthropic offers for getting the model to finish a whole task, and rewriting them is advised against.